**Switching Claude's browser for just one task**

*My default is the built-in browser in Claude Desktop and I like it that way. Occasionally I need Claude on a page in my own Chrome, though. Must I flip the setting back and forth every time?*

No, leave the setting alone and name the browser in your request:

> Use Claude in Chrome to summarize the report I have open.

Claude in Chrome is the extension that lets Claude work in your own Chrome browser. The same approach works in reverse if Chrome is your default.

When the browser you named isn't available, Claude tells you and asks before it switches. When you name no browser, Claude carries on with whichever one is available.